Samuel, a financial analyst, installed a bundle for his role during Claude's guided setup. He remembers that it came with ready-made shortcuts but never wrote down their names, so he has been typing long requests from scratch.

In Claude Cowork he only needs to type one character:

```
/
```

That shows the slash commands installed by his plugin. A plugin is the package of skills, connectors, and slash commands for a role, so what appears reflects the plugin he installed. If Samuel has no plugin yet, or wants to revisit his choice, he can type `/setup-claude` in a new conversation and press enter to pick a role and install a matching plugin. For more ideas organized by role, he can also browse the Cowork use cases.